**Q: I marked a customer as eligible for Enterprise Frontier Safeguards, and the Claude Console showed me a Verification Portal link. I assume I have to forward it so Anthropic can verify them?**

You don't. Once your platform has marked a customer as eligible for Enterprise Frontier Safeguards (EFS), your mark stands in for Anthropic's own verification, and Anthropic accepts it as such. On Claude Platform there's no EFS verification link for you to generate or send to that customer. The Claude Console might still display a link to the Verification Portal (https://portal.anthropic.com) while you're adding or marking a user profile, but you have no need of it for a customer you marked.